**Can Claude Code run a plain shell command in the background, in a way that lets me drop in on it and leave again?**

Version 2.1.154 (May 28, 2026) added this. Inside `claude agents`, typing `! <command>` ran a shell command as a background session, which you could attach to and detach from. The release also offered a command-line form, `claude --bg --exec '<command>'`. For example:

```bash
claude --bg --exec 'npm test'
```

The equivalent inside `claude agents` is to type `! npm test`. Both forms were two routes to the same feature, so choose the `!` prefix when the agents view is already open and the `--bg --exec` flags when you are at your shell prompt.